**ZDR, BAA, CMEK, and IP allowlists under Linked billing**

Zero data retention (ZDR), a business associate agreement (BAA), customer-managed encryption keys (CMEK), and an IP allowlist are arrangements that a customer's Claude organization can have. None of the customer's four applies to a Claude API request that your app bills to that customer through Linked billing, a beta feature of Claude Platform OAuth. Anthropic's warning is direct: don't offer Linked billing to a customer that needs HIPAA, FERPA, or customer-managed encryption key coverage for this usage.